**Q: For production, I can tune the Zoom Linux bot's retries with environment variables instead of editing the defaults in code, right?**

A: Right, and the Meeting SDK Bot (Linux) guide in the partner-built Zoom plugin for Claude (anthropics/knowledge-work-plugins) recommends that for production. Its `loadConfig()` function starts from the defaults in the `BotConfig` settings struct and overrides them from four variables when they are present: `BOT_JOIN_RETRY_ATTEMPTS`, `BOT_JOIN_RETRY_INTERVAL_MS`, `BOT_RECONNECT_MAX_ATTEMPTS` and `BOT_RECONNECT_BASE_DELAY_MS`. An unset variable leaves the default in place. This shortened excerpt shows one of the four overrides:

```cpp
BotConfig loadConfig() {
    BotConfig cfg;
    const char* env;

    if ((env = getenv("BOT_JOIN_RETRY_ATTEMPTS"))) {
        cfg.join_retry_attempts = atoi(env);
    }

    return cfg;
}
```